**Claude Managed Agents: definition**

Claude Managed Agents is Anthropic's suite of composable APIs for building and deploying autonomous agents. It supplies four things needed to get long-running agents into production: the agent harness, which calls Claude; sandboxes, where the agent's code runs; credential handling; and session history. Self-hosting, announced in private beta on November 12, 2026, is one way of running it.